**Q: What does the VERIFY tag mean in the claude-for-legal law-student plugin?**

The full marker is `[VERIFY: claim — check source]`. Anthropic's law-student plugin attaches it to a statement that is offered as likely correct but that you should confirm before relying on it. The places to confirm it are your outline, your casebook, your prep course or the primary source.

Expect to see it often. The plugin's README says the marker is used liberally in five skills: bar-prep-questions, case-brief, flashcards, legal-writing and irac-practice. It is one of several inline confidence markers that the plugin's content-generating skills place in their output.